To remove an RBAC Group's Claude Code managed settings from a shell, a Claude Enterprise administrator can run this command with an organization-level Admin API key scoped `write:claude_code_managed_settings`:

```bash
curl https://api.anthropic.com/v1/organizations/claude_code/managed_settings/rbac_groups/$RBAC_GROUP_ID \
    -X DELETE \
    -H 'anthropic-version: 2026-10-21' \
    -H 'anthropic-beta: ce-claude-code-managed-settings-2026-10-06' \
    -H "Authorization: Bearer $ANTHROPIC_API_KEY"
```

The `anthropic-version` line may be dropped, whereas omitting the `anthropic-beta` line leads to a `404`. This command invokes Delete RBAC Group Claude Code Managed Settings in the Claude Code Managed Settings API, a beta restricted to Claude Enterprise organizations.